**I assumed the AfterShip Post-Purchase plugin for Claude has blocklist tools for returns but nothing for allowlists. Is that so?**

No, it has tools for both kinds of list, three apiece. The return allowlist tools in the AfterShip Post-Purchase plugin are `add_return_allowlist`, `list_return_allowlist`, and `remove_return_allowlist`. The return blocklist tools follow the same pattern: `add_return_blocklist`, `list_return_blocklist`, and `remove_return_blocklist`. Each list therefore has an add tool, a list tool, and a remove tool. All six appear among the plugin's tools in its Claude marketplace listing, next to the tools for shipments and for processing returns.